# Runbook: alerting on auto mode denials in Claude Code

**Where the alert lives.** Build it in your SIEM (Security Information and Event Management platform) or observability backend. Claude Code sends raw OpenTelemetry events only, leaving alerting, baselining, anomaly detection, and correlation across sessions to that system.

**Step 1: select the events.** Take `tool_decision` events that have a `classifier_verdict` attribute. These show that the auto mode classifier allowed or blocked a tool call, or that Claude Code denied the call although the classifier gave no verdict.

**Step 2: split out denials without a verdict.** The values `"no_verdict"` and `"unavailable"` identify them. Include `permission_mode` and `tool_name` in the alert. If you want `classifier_category` too, the sessions need `OTEL_LOG_TOOL_DETAILS=1`.

**Step 3: add the refusing check where it exists.** A session on v2.1.307 through v2.1.311 that still sends `safety_event` offers a second view, and the event applies to no other sessions. Its `category` names the check that refused a call or required a permission prompt. `"auto_mode_block"` is one example value, alongside `"managed_policy"`, `"permission_rule"`, and `"hook"`. When the call didn't run, `decision` is `"reject"`. Pull `reason_code`, `rule_source`, `tool_name`, and `tool_use_id` for context.

**Caution.** Certain calls have no safety event, so use `safety_event` to enrich the alert and keep `tool_decision` as the trigger.